# Moving a usage report from Claude Console to Claude Enterprise

The Usage and Cost Analytics API (beta) uses the same endpoints, parameters and response fields for both organization types, so a report written for Claude Console can be pointed at Claude Enterprise with a `read:analytics` key. The dimensions need a review, because several behave differently after the move.

**Remove `api_key_id`.** It applies only to Claude Console organizations. In an Enterprise organization it is `null` on every row, and an `api_key_ids[]` filter matches nothing. The reverse holds for `slack_channel_id`, which is Enterprise only and was of no use before the move.

**Keep `model` and `actor`.** Both apply everywhere. Some rows grouped by `model` will still show `null`, since code execution usage has no model. That is a row without a value and does not signal a failed migration.

**Recheck model names.** A typo in `models[]` produces an empty match with no error, which looks the same as filtering on an inapplicable dimension. When a ported query returns nothing, test both explanations.

**Add `rbac_group_id` only if teams are available.** Where they are not, the request returns an error.

**Leave out `organization_id` unless the key belongs to a parent organization.** The dimension and its `organization_ids` filter (`organization_ids[]` in curl) return an error for every other caller.

The useful distinction is between quiet and loud failures. Most inapplicable dimensions degrade to `null`. The ones that return an error are `rbac_group_id`, `organization_id`, `claude_project_id`, project tags, and chat and session tags, so the report needs error handling around them.